**`max_tokens` and `effort` in a request converted from Claude Sonnet 5.5's `between_tools`**

`max_tokens` needs to go up when a Messages API request moves from Claude Sonnet 5.5 with `between_tools` thinking to Claude Opus 5.6, because thinking needs room inside that limit. `effort`, set in `output_config`, goes down wherever less thinking is wanted. A Sonnet 5.5 request with `"max_tokens": 4096` and `"thinking": {"type": "between_tools"}` can become:

```json
{
  "model": "claude-opus-5-6",
  "max_tokens": 16000,
  "output_config": { "effort": "low" },
  "messages": [{ "role": "user", "content": "..." }]
}
```